**Q: I have a script that produces our API credential. Can Claude Code call it, or does that need admin-level config?**

Claude Code can call it, and no admin-level configuration is required. The `apiKeyHelper` setting generates the API credential with your own command, so your script is what produces the credential.

`apiKeyHelper` has the scope `Any file`. That means you can set it in user settings at `~/.claude/settings.json`, project settings at `.claude/settings.json`, or local settings at `.claude/settings.local.json`. It is equally valid in managed settings, so an organization that wants to supply the command can include `apiKeyHelper` in what it deploys.